**Q: I watch our spend closely. If the Claude apps gateway starts adding guardrail tags to prompts for Amazon Bedrock, won't that break prompt caching or inflate token counts?**

Anthropic's testing found neither effect. A tagged session kept its prompt cache reads from one prompt to the next, and the tags added no input tokens.

The tags come from `input_tagging`, a key in the `guardrail` block of a Bedrock upstream in `gateway.yaml` that supplies the input tags the prompt attacks filter needs. It requires Claude Code v2.1.316 or later on the gateway server. Try it on a test gateway first anyway: according to Amazon Bedrock's documentation, every filter in the guardrail stops evaluating untagged content once a request carries input tags.